**The "can't tell" verdict**

"Can't tell" is the verdict for a Claude API latency test whose measured difference falls inside the noise, meaning the gap between two runs of the unchanged setup on the eval. It says that the test could not separate the change's effect from ordinary run-to-run variation. It is a different statement from "no change": the edit may have sped things up or slowed them down by an amount too small for the test to see. The verdict counts as a result and is reported as one.